**A conversation meant for the whole company**

At a logistics firm, a dispatcher has worked out a useful route-planning conversation in Claude.ai and wants every coworker to see it. She ends up pasting it into an email, and asks IT whether company-wide sharing was ever switched on. Claude.ai has an organization setting for this: it lets members share a chat with everyone in the organization.

The IT lead can trace changes to that setting through the Claude Compliance API. In the response from `GET /v1/compliance/activities`, a `ClaudeOrganizationSettingsUpdated` activity lists its changes in an `updates` array. The entry to look for is `ClaudeAIChatOrgSharingEnabled`, with type `claude_ai_chat_org_sharing_enabled`. Its `previous_value` and `current_value` fields are each an optional boolean or null. Project sharing is recorded under a different type, `claude_ai_project_sharing_enabled`, so matching on the word "sharing" alone would mix the two.